**Q: Claude Code keeps failing to update itself. I assume the only option is to switch automatic updates off?**

No, there are two options. For the case where Claude Code can't update automatically, the troubleshooting guide in Anthropic's claude-code-monitoring-guide repository lists the npm permission fix first. That fix creates a user-writable npm prefix: make a directory with `mkdir -p ~/.npm-global`, run `npm config set prefix ~/.npm-global`, add `~/.npm-global/bin` to PATH, and install again with `npm install -g @anthropic-ai/claude-code`. The alternative is the one you had in mind, which disables the auto-updater through an environment variable:

```bash
export DISABLE_AUTOUPDATER=1
```